More complex connectivity components became Optiver's focus in September, after a May pilot that had required a heavy harness. Working in Claude Code with skills drawn from the trading firm's internal AI platform, Agent Workbench, Claude cut down manual testing, caught bugs and read the developer documentation of exchanges. One model family carried on when infrastructure problems interrupted testing and followed the skills without that harness. Of the models in use (Claude Fable 5, Fable 5.1 and Opus 5.5), the Optiver case study names Fable as that clearest step up.